**Briefing: handling large files, large batches and forms**

Anthropic's anthropics/skills repository contains a pdf skill whose advanced reference, REFERENCE.md, addresses several ways that PDF work can run into trouble.

**Size.** For large PDFs the reference gives three pieces of advice. Streaming approaches are preferred to loading the whole file into memory, `qpdf --split-pages` divides large files, and pypdfium2 (a Python binding for PDFium) can process pages individually.

**Memory.** A pypdf function shows chunked processing, with `PdfReader` and `PdfWriter` imported from `pypdf`:

```python
def process_large_pdf(pdf_path, chunk_size=10):
    reader = PdfReader(pdf_path)
    total_pages = len(reader.pages)

    for start_idx in range(0, total_pages, chunk_size):
        end_idx = min(start_idx + chunk_size, total_pages)
        writer = PdfWriter()

        for i in range(start_idx, end_idx):
            writer.add_page(reader.pages[i])

        with open(f"chunk_{start_idx//chunk_size}.pdf", "wb") as output:
            writer.write(output)
```

The `min` call keeps the last chunk within the page count. At the default chunk size of 10, a 25-page document produces `chunk_0.pdf` and `chunk_1.pdf` with ten pages each and `chunk_2.pdf` with five.

**Bad files in a batch.** The function `batch_process_pdfs(input_dir, operation='merge')` finds its inputs with `glob.glob(os.path.join(input_dir, "*.pdf"))`. Each file is handled inside `try/except`: `logger.info` records the ones that succeed, while a failure goes to `logger.error` and is followed by `continue`. One faulty PDF therefore leaves the rest of the batch running.

**Forms.** The reference advises pre-validating form fields before processing them. It also says that pdf-lib, a JavaScript library, maintains form structure better than most alternatives.